Delete External Key on Google Cloud (Anthropic managed) goes through `claude.googleapis.com`. The usual path, `/v1/organizations/external_keys/{external_key_id}`, follows a prefix that contains the Google Cloud project. The Bearer token is an application-default access token printed by gcloud:

```bash
curl https://claude.googleapis.com/v1/projects/$ANTHROPIC_GOOGLE_CLOUD_PROJECT/locations/global/claudeOrganization/invoke/v1/organizations/external_keys/$EXTERNAL_KEY_ID \
    -X DELETE \
    -H 'anthropic-version: 2026-10-21' \
    -H "Authorization: Bearer $(gcloud auth application-default print-access-token)"
```

The request deletes the external key config, and it is rejected if any workspace still references that config.